Ten minutes after submitting a bulk job of event invitations to Claude, the developer of a wedding-planning app noticed that the prompt template named the wrong venue. The Ruby script had already exited, and he wanted to call the job off.

What he submitted is a Message Batch, a group of Claude API requests that can take up to 24 hours to process. The Ruby SDK cancels one by its ID:

```ruby
client.messages.batches.cancel(batch.id)
```

This needs the `batch.id` returned by `client.messages.batches.create`, which is one more reason to store it at creation. When reading a batch's output through `client.messages.batches.results_streaming(batch.id)`, his code should handle `:canceled` as one of the possible `result.type` values, alongside `:succeeded`, `:errored` and `:expired`. He can then submit a new batch with the corrected venue.